An app with its homepage on `example.com` and its redirect URI on a vendor's domain can be submitted for review in the Claude Console with only `example.com` proven. The homepage has to be on a domain of your own, not a hosting service's shared domain, but the redirect URI's domain isn't part of the proof. That is the extent of domain proof at publishing time for Sign in with Claude, which is in beta.